**Validation of `external_key_id` on Claude Platform on AWS**

`external_key_id` identifies the customer-managed encryption key (CMEK) for a Workspace and is a parameter of the beta Create Workspace endpoint (`POST /v1/organizations/workspaces`). On Claude Platform on AWS, the key it references is validated against the Workspace at the moment of attachment. As a result, a problem with the key policy is reported as an error on the request that attaches the key.